**Identifying the tool, resource or prompt in a header**

When a Model Context Protocol (MCP) client calls a tool, reads a resource or gets a prompt over Streamable HTTP, the target's identifier must be visible in the POST request's headers as well as in the JSON-RPC body. SEP-2243, dated 2026-02-04, takes the value from `params.name` or `params.uri` and requires it for `tools/call`, `resources/read` and `prompts/get` requests. The header that holds it is `Mcp-Name`.

```http
Mcp-Method: resources/read
Mcp-Name: file:///projects/myapp/config.json
```